Ten weeks before the bar exam, Grace, a parent of two, has no idea how to divide her limited hours, and her fixed calendar ignores how she actually performs. Two linked skills in the Law Student Plugin from Anthropic's claude-for-legal repository address this.

```
/law-student:study-plan
/law-student:session <subject> <n>
```

The `study-plan` skill builds or updates a long-term study plan. The plan has phases, subjects arranged by weakness, and an adaptive daily schedule drawn from session history. The `session` skill runs a focused set of N questions on one subject, with the count given as `<n>`, and then updates the plan with the results. The two work together because sessions supply the history that the schedule adapts to. Grace builds the plan first, then runs sessions on subjects such as Property so that her results feed back into it.